**So Scribd's Claude-generated descriptions were already showing up in search results when Anthropic wrote about it, right?**

Not yet at that point. When Anthropic published its case study, Scribd, Inc. was still preparing to integrate the Claude-generated descriptions into search results. What it had already done, beyond adding them to document pages, was incorporate them into the recommendations on its homepage. There it had seen improvements similar to those on document pages, where Scribd's Steve Neola reported a 7% increase in viewers who went on to sign up and subscribe.